Nothing warns a developer when a descriptively named results folder is left out of the claude-api skill's full eval viewer. The only clue is a variant count lower than expected, for example "1 variant" where a baseline and a second variant were both run. To recover the missing results, change the folder's name and run the report builder again. The accepted names for variant directories are `baseline` and `v<N>`.